**Writing a script that waits for my self-hosted Claude Managed Agents Compose server. Which URL do I poll, and should it give up on the first answer that isn't ready?**

Poll the readiness endpoint:

```bash
curl -s http://127.0.0.1:8400/cma-server/readyz
```

There are three statuses to handle:

- `"status":"ready"` means the server is ready, so the script can move on.
- `"status":"degraded"` can appear for a few seconds right after start, while the server's first checks run. Don't fail on the first one; wait and ask again. If the server stays `degraded`, troubleshoot it.
- `"status":"not_ready"` also calls for troubleshooting.

Port 8400 is where the Docker Compose development stack publishes the server, over plain HTTP on `127.0.0.1` by default.